**Why short Claude sessions gain less from the cache**

A loop with few turns re-reads little, so it has less to save. Anthropic's internal, directional numbers show the spread as uncached cost divided by cached cost. Claude Haiku 5.5 on short Claude Managed Agents sessions came to 1.7x. On SWE-bench Pro the ratio was 3.1x for Claude Sonnet 5.5 and 3.3x for Claude Opus 5.5. An agent triaging bug reports with Claude Sonnet 5.5 reached 7.3x. The payoff from prompt caching therefore varies with how many turns a task takes.